Dmitri has just removed the API key from his language-tutoring app and switched to a client ID. He runs it in the iOS simulator and gets `ClaudeError.attestationUnsupported`.

That error is expected. In Claude for Foundation Models, the beta Swift package for the OS 27 betas, `.appAttest` authentication needs three things:

1. A registered app. Dmitri registers the team ID and bundle ID in the Anthropic console, which issues a client ID. That ID is public configuration, safe to include in the app binary.
2. The App Attest entitlement, `com.apple.developer.devicecheck.appattest-environment`, which requires an explicitly registered App ID.
3. A physical device. Simulators and hardware without a Secure Enclave throw the error he saw.

He keeps `.apiKey` for simulator iteration only, since a bundled key is extractable from a shipping app, and tests attestation on a real phone:

```swift
ClaudeLanguageModel(name: .sonnet5, auth: .appAttest(clientID: "clid_..."))
```